A patient advocate reviewing a draft study asks what enrolled volunteers will be told if a new danger turns up midway.

Subsection 8.3.7, as drafted by Anthropic's clinical-trial-protocol skill, gives three triggers: new safety information that may affect risk/benefit or willingness to participate, a Suspected Unexpected Serious Adverse Reaction (SUSAR, meaning serious, unexpected and related) at this site or others, and a protocol amendment addressing new risks. The investigator notifies participants, provides a written summary, allows questions and documents the notification in study records.

If new risks are identified, the informed consent form is amended and submitted to the institutional review board (IRB) for approval. Currently enrolled participants go through re-consent, and new participants sign the updated form. Participants always have the right to withdraw, and the new information may prompt some to do so. The skill's draft is preliminary and carries no IRB approval.